When an LLM application initiates a connection to obtain context, the Model Context Protocol (MCP) calls that application a host. The connector inside the application is named a client, and the service providing context and capabilities is named a server. The messages that establish communication among these three MCP roles follow the JSON-RPC 2.0 format.